A pooled group budget in Claude Enterprise is one monthly amount shared by a group, and it works alongside each member's own monthly limit. Every request counts against both. A member stops when their own limit runs out, or when every pooled budget they can use is used up. Usage can go slightly over a limit before it pauses. Admins should set the per-member limit as a guardrail, not as an equal share of the pool.